Skills, which are folders of instructions that teach Claude specific tasks or workflows, are described in Anthropic's "Complete Guide to Building Skills for Claude" as "one of the most powerful ways to customize Claude for your specific needs." The guide's reasoning is that a skill removes repetition. A user no longer has to re-explain preferences, processes and domain expertise in every conversation, and can instead "teach Claude once and benefit every time."